**Q: My reconciliation logic is `alive = created and not deleted`, built from Activity Feed events. Any holes?**

One. Reconciling a project 404 from the Claude Compliance API against `claude_project_created` and `claude_project_deleted` activities is the right approach, and it works after the fact because the Activity Feed keeps exposing a project's lifecycle events once the project itself is gone.

The gap is in `not deleted`. When your organization's retention policy deletes a project, the feed records no `claude_project_deleted` activity, so your expression would report that project as alive. Treat "created, no delete event, returns 404" as undetermined. It could be a retention deletion, or an existing project in the new projects experience, where the API doesn't return every project.